**Q: Where did the org-wide global routing opt-out for the Claude API go? What do I use now?**

**A:** It has been replaced. The legacy opt-out was an organization-level setting that restricted all requests to US-based infrastructure. Data residency controls now do the job through two mechanisms:

- **Per request:** set `inference_geo` to `"us"` or `"global"` on each API call. The parameter works on Claude 4.6 and later models, and earlier models return a 400 error.
- **Per workspace:** `default_inference_geo` and `allowed_inference_geos`, set in the Claude Console, enforce a geo policy across all keys in the workspace. The first is the fallback when a request omits the parameter, and the second lists the geos that may be used.

Workspaces that had the opt-out were migrated automatically, with both settings pointing to `"us"`.